# Worked Example: Tracking a Co-host's Breakout Room Roles in the Zoom Windows Meeting SDK

Suppose that an application built on the Zoom Windows Meeting SDK runs for a co-host. The SDK governs breakout rooms through roles, and the breakout rooms guide in the partner-built Zoom plugin gives Admin + Data as the typical co-host combination. A host would typically have Creator + Admin + Data, and a regular participant Attendee + Data.

**Gaining the roles.** Roles are delivered to the application's implementation of `IMeetingBOControllerEvent`, with one callback per role that carries the interface pointer. The plugin's example listener keeps each pointer, shown here without its log lines:

```cpp
void onHasAdminRightsNotification(IBOAdmin* pAdminObj) override {
    m_boAdmin = pAdminObj;
}

void onHasDataHelperRightsNotification(IBOData* pDataHelperObj) override {
    m_boData = pDataHelperObj;
}
```

The accessors `GetAdmin()` and `GetData()` then return these pointers. The remaining assignment callbacks are `onHasCreatorRightsNotification(IBOCreator*)`, `onHasAttendeeRightsNotification(IBOAttendee*)` and `onHasAssistantRightsNotification(IBOAssistant*)`.

**What the co-host can now do.** With `IBOAdmin`, the application can manage running breakout rooms, assign users, broadcast and receive help requests. With `IBOData`, it can read names, user assignments and breakout room info.

**Losing a role.** If the Admin role is removed, a callback with no arguments signals it, and the example clears the stored pointer:

```cpp
void onLostAdminRightsNotification() override {
    m_boAdmin = nullptr;
}
```

From then on `GetAdmin()` returns `nullptr`, while `m_boData` is untouched by this handler. The other removal callbacks, `onLostCreatorRightsNotification`, `onLostAttendeeRightsNotification`, `onLostDataHelperRightsNotification` and `onLostAssistantRightsNotification`, also take no arguments, and the example resets the matching pointer in each.